A transcription service resends any failed agent request unchanged. Three failures keep coming back: one after a field was left out, one after an ID was mistyped, and one after a very long transcript was pasted into the body.

Claude Managed Agents (beta) endpoints distinguish these cases by HTTP status and by the `error.type` value in the JSON error body:

| Status | `error.type` | Meaning |
|---|---|---|
| 400 | `invalid_request_error` | Malformed request, or required parameters are missing |
| 404 | `not_found_error` | The requested resource doesn't exist |
| 413 | `request_too_large` | The body is over the maximum allowed size |

Each code points the developer somewhere different. A 400 calls for checking the request's shape and its required fields. A 404 calls for checking which agent, session or other resource was named. A 413 calls for a smaller request body.